In-meeting event wiring is step four of the six-step core sequence in the Meeting SDK iOS lifecycle workflow, a guide included in the partner-built Zoom plugin in anthropics/knowledge-work-plugins. It comes directly after step three, the join/start decision branch. The events it covers are audio, video, chat, share and webinar, with the guide adding the qualifier "where needed."